**We're replacing Zoom's meeting interface with our own in a C++ Windows app. What should I know going in?**

For a custom UI on the Zoom Meeting SDK for Windows, the `zoom-meeting-sdk-windows` skill (partner-built Zoom plugin, Anthropic's knowledge-work-plugins repository) flags three things. There are 13 required virtual interface methods, listed in `references/interface-methods.md`. SDK rendering involves child HWNDs (Windows window handles) and D3D, which `concepts/custom-ui-architecture.md` explains. You also have to choose between an SDK-rendered approach and a self-rendered one that works from raw data, a choice covered in `concepts/custom-ui-vs-raw-data.md`. Complete working code is in `examples/custom-ui-video-rendering.md`.